An IT administrator, Gareth, tested the address of an HTTP MCP server that Claude Code couldn't connect to. His `curl -I` request returned `405`, and he began drafting an outage report to the vendor.

That code doesn't signal an outage. Many MCP endpoints answer POST requests only, so the results read this way:

- `404` or `405`: the server is up and reachable from this machine.
- `401` or `403`: the server is up and wants authentication.
- No response: check the URL and the network.

For a `401` or `403`, the fix depends on the server. With OAuth, run `/mcp` in a Claude Code session, select the server, choose `Authenticate` and sign in through the browser. Servers that take a token, GitHub's among them, receive it when added:

```bash
claude mcp add --transport http <name> <url> --header "Authorization: Bearer <token>"
```